A marketing manager complains that building a long deck with Claude for PowerPoint was slow. Lucas, who supports the add-in, opens the turn in the company's OpenTelemetry backend and finds model calls and tool calls nested underneath another tool call, which looks to him like a tracing bug.

The nesting is how Claude for M365 records work that a tool sets off. An `agent.subagent_stream` span, which covers a model call that a tool makes, is usually a child of the `agent.tool_execution` span of the tool that made the request. For a PowerPoint slide worker, that parent is the `delegate_slides` span. A slide worker's own tool call is likewise a child of the `agent.tool_execution` span of its `delegate_slides` call.

To review the slide workers, Lucas expands `delegate_slides`. If the task pane closes or reloads mid-turn, an open `agent.subagent_stream` span is not ended, so it is not sent.